**Q: I assumed one setting in Claude Managed Agents covers both spawning threads and starting workflow runs. Is it a single switch?**

No. The Claude Managed Agents beta Sessions API describes the two abilities with separate types. Whether the agent can start workflow runs is expressed by `BetaManagedAgentsSessionMultiagentWorkflows`, while spawning session threads is expressed by `BetaManagedAgentsSessionMultiagentSubagents`.

The workflows type has two variants. `BetaManagedAgentsSessionMultiagentWorkflowsEnabled` has `type: "enabled"` and means that the agent can start workflow runs. `BetaManagedAgentsMultiagentWorkflowsDisabled` has `type: "disabled"` and means that the agent cannot start workflow runs. To learn whether a session's agent may start a run, read the `type` of the workflows value rather than the subagents value.